**First day setting up Claude Tag in Slack. What do I do, and does the order matter?**

Order matters: the day-one checklist for Claude Tag, which is Claude working in your team's Slack channels, is meant to be completed in sequence.

1. Pair the Slack workspace.
2. Connect GitHub and your other tools by creating Claude Tag's own account in each one it will use.
3. Fund usage, launch, and set limits.
4. Decide who may use it at all, through the `Who can tag Claude` row on the Claude Tag page.
5. Bind the pilot channel's access.
6. Write the pilot channel's instructions.
7. Run one test task.

Pairing covers the whole workspace, so after launching in step 3, limit Claude Tag to your pilot channel.